# Decision guide: which data terms cover your Claude Science work?

Your plan determines the terms for the Claude Science desktop app. Access to that standalone app ended on December 16, 2026 (January 8, 2027 for Enterprise), and Claude Science is now in Claude.

**If you are on a Team or Enterprise plan,** the Commercial Terms of Service apply. They say that Anthropic "may not train models on Customer Content from Services." Anthropic may use content to improve its models only when your organization expressly chooses to allow that. As between the parties, and to the extent applicable law permits, your organization "retains all rights to its Inputs" and "owns its Outputs." Outputs include the analyses, code, and results that researchers produce with Claude Science.

**If you are on a Pro or Max plan,** three things apply instead: the Consumer Terms of Service, the Anthropic Privacy Policy, and your Claude privacy settings in the Settings panel.

Next, check whether you send feedback from other Claude products. Both cases below concern people who have used Claude Science with a personal account.

| Action | Account it applies to | What Anthropic receives |
| - | - | - |
| Rating a reply in a chat on claude.ai or in Claude Desktop | Free, Pro, Max, or Ultra, or a Team or Enterprise organization whose admin has turned on **Rate chats** | The entire current conversation |
| Running `/feedback` or `/bug` at the Claude Code prompt | Pro, Max, or Ultra | Your report and the entire current conversation |

Anthropic receives both kinds of submission for future improvements to its products and safety models.